SSRF protection in an MCP tunnel on Claude Platform (research preview) depends on the proxy restricting which upstream addresses it dials, with RFC1918 private ranges as the default. An allowlist entry matching all IPv4 addresses removes that server-side request forgery defense completely. The entry in question is `0.0.0.0/0` under `upstream.allowed_ips`, and it should stay out of any deployment other than a local test. A narrow CIDR around the needed address resolves IP validation failures while keeping the restriction.